**Live chat moderation for a streaming site**

Messages scroll past by the thousands during a popular broadcast, and a streaming startup must flag abusive ones while the chat is still moving. A keyword blocklist misses sarcasm, so the developer wants a model that can reason about meaning without breaking a small budget.

Claude Haiku 5.5 is the Claude model to consider first here, because it is the pick when the lowest latency and price are needed. Four kinds of work point to it: real-time applications, high-volume intelligent processing, cost-sensitive deployments that still need strong reasoning, and subagent tasks, meaning pieces of work handed off by a larger agent. The moderation job matches the first three at once.

The developer implements the filter on Haiku 5.5, tests it thoroughly on past chat logs, and upgrades only if a specific capability gap appears.